The merit assessment in the `/demand-received` skill of Anthropic's claude-for-legal litigation-legal plugin is a structured read, not a legal opinion. Claude considers whether the facts alleged in the demand letter align with what the company knows and whether the cited legal basis actually applies. It looks at the strength of the sender's story and the company's likely defenses, and compares damages demanded with what a court would likely award. It also weighs leverage and pressure: whether the sender is credibly prepared to sue, has capacity, or is a repeat-litigant adversary.